**Reference card: `auto` versus `any` with parallel tool use switched off (Python SDK)**

Setting `disable_parallel_tool_use` to true inside `tool_choice` stops a Claude API response from carrying several tool calls. One question selects the `tool_choice` type: can the application live with a reply that is only text?

| Answer | Type | Calls per response | Caution |
|---|---|---|---|
| Yes | `auto` (the default type) | Zero or one | Claude may answer in plain text |
| No, a call must happen | `any` or `tool` | Exactly one | 400 error on models without forced tool use |

On a model that lacks forced tool use, the second row is unavailable, and the first row serves as the fallback.

Both requests below share one tool definition and one message list, written as in any standard tool use request:

```python
client = Anthropic()

tools = [
    {
        "name": "get_weather",
        "description": "Get the current weather in a given location",
        "input_schema": {
            "type": "object",
            "properties": {"location": {"type": "string"}},
            "required": ["location"],
        },
    }
]
messages = [{"role": "user", "content": "How is the weather in Denver and Miami?"}]

at_most_one = client.messages.create(
    model="claude-opus-5-6",
    max_tokens=1024,
    tools=tools,
    tool_choice={"type": "auto", "disable_parallel_tool_use": True},
    messages=messages,
)

exactly_one = client.messages.create(
    model="claude-opus-5",
    max_tokens=1024,
    tools=tools,
    tool_choice={"type": "any", "disable_parallel_tool_use": True},
    messages=messages,
)
```

The first call, on Claude Opus 5.6, never returns more than one tool call and may return none. The second uses Claude Opus 5 because that model supports forced tool use, and its response contains exactly one call. Before the model name in the second call is changed, confirm that the replacement supports forced tool use, since `any` otherwise produces a 400 error.